Before a second tenant goes live on self-hosted Claude Managed Agents, check what it would share with the first. The database must be different, the server API key must be different, and the workers that run the agent's shell and file tools must be different. If a secret manager is in use, the two sets of secrets need separating there as well. Together these make a separate deployment, the arrangement used both for tenants and for workloads at different trust levels.